**I run the MCP Inspector CLI on a remote box and my browser is on my laptop. How does the OAuth redirect get back?**

You have two routes. The MCP Inspector CLI and TUI callback must bind a loopback host, so you can't expose it on the remote machine's network address. The first route is to forward the callback port (6276 by default) to the machine with the browser, so that the redirect reaches the listener. The second is to complete the login in a web Inspector instead. For that, `--print-handoff` prints a `portForwardCmd` covering the web Inspector's ports. The Inspector's clients share tokens on disk, so a login finished in the web client is usable from the CLI and TUI.